Neither removal nor replacement is available once your own Google Cloud KMS key is in use with Claude. What differs between products is the point of no return. On Claude Platform it comes when you attach the key to a workspace, and on Claude Enterprise it comes when you add the key, which commits the whole organization. The feature with this rule is customer-managed encryption keys (CMEK). It also carries a second warning: deleting the key leaves the protected data unrecoverable by Anthropic.